**Tracking end users on a platform built with Claude**

Grace runs engineering for a platform that resells a Claude-powered writing tool to many customers. She postponed modelling those users through Anthropic's API until the feature was out of beta, and she now wants to know which SDK release has the pieces she needs.

The feature is User Profiles, and the Anthropic TypeScript SDK built it up over three releases. Version 0.136.0 (2026-10-20) made User Profiles generally available. Version 1.1.0 (2026-10-21) added enforcement status, enforcement actions and a filter to user profiles. Version 1.4.0 (2026-11-02) added `user_profile_id` to External Keys and to Workspaces.

Grace targets 1.4.0 to get all three. If her project is still on a 0.x release, the upgrade passes through 1.0.0 (2026-10-21), whose new API version 2026-10-21 was marked as a breaking change.